**Q: You know those little tips that show next to the spinner while Claude Code is working? I'd love to swap in my own. Possible?**

Yes, through the `spinnerTipsOverride` setting, which Claude Code 2.1.45 added for customizing spinner tips. You give `tips` an array of custom tip strings. The `excludeDefault` option is optional: setting `excludeDefault: true` shows only your custom tips instead of the built-in ones.

```json
{
  "spinnerTipsOverride": {
    "tips": ["Run the tests before committing", "Keep pull requests small"],
    "excludeDefault": true
  }
}
```

With this configuration, the two strings in `tips` are the only tips that Claude Code displays.